A team may feel overallocated without numbers to show it, or may be choosing between hiring and dropping the priority of some work. Quarterly planning may be approaching, or someone may want to test whether the projects ahead can be staffed by the people available. Anthropic's Operations plugin, in the knowledge-work-plugins GitHub repository, lists all four cases as reasons to run its `/capacity-plan` skill.